**A Vertex AI deployment that needs a backup model for refusals**

Fallbacks are opt-in, so a refused Claude request simply stops unless one is configured. A team running on Vertex AI cannot configure it with the beta server-side `fallbacks` parameter, which is unavailable there, just as it is on Amazon Bedrock and Microsoft Foundry. Claude Platform on AWS calls for the same handling, because the parameter is absent from its documented features. In all four cases the fallback moves to the client: register `BetaRefusalFallbackMiddleware` on the SDK client.